**Q: Can I keep unified Claude on lighter models without touching our other Claude products?**

Yes, with Efficient mode. In the unified Claude experience for Claude Enterprise, where Chat and Cowork are merged, Efficient mode keeps unified Claude on Sonnet and Haiku models, and new sessions start on Claude Sonnet 5.5 at low effort. An admin can turn it on for the whole organization on the Models page, or only for specific custom roles. Other products aren't affected by the setting. Separately, your organization's model allowlist also applies to unified Claude, so the model restrictions you've set there carry over.